`agent` and `environment_id` are required parameters when creating a scheduled deployment in Claude Managed Agents (beta), the object that starts sessions on a cron schedule. Both take the same shapes as in `sessions.create`, so values that work for creating a session directly also work here. In the Python SDK's `client.beta.deployments.create` call they can be passed as IDs:

```python
agent=agent.id,
environment_id=environment.id,
```